**Slash commands of the Notion plugin for Claude Code**

The Notion plugin for Claude Code is used, after installation, through slash commands. Examples include these three:

```
/notion-search
/notion-create-page
/notion-query-database
```

The command `/notion-search` finds content across the Notion workspace. Drafting a new document is the job of `/notion-create-page`, and `/notion-query-database` pulls data from the user's Notion databases.